A group's `role_ids` field, as returned by the Admin API for Claude Enterprise, holds the IDs of the custom roles attached to that group. The custom role endpoints under `/v1/organizations/rbac_roles` resolve those IDs to names and permissions. An empty array, `[]`, says the group has no roles. `null` says role data was temporarily unavailable, and the read should be retried.